**I'm tired of hand-writing the loop that runs tools and feeds results back to Claude. Does the SDK have something for this?**

It does: the tool runner. This abstraction in the SDK for the Claude API automatically takes care of three things, which are the agentic loop, error wrapping, and type safety.

The agentic loop is the cycle you've been coding yourself. Claude responds with a `stop_reason` of `tool_use` and one or more `tool_use` blocks, the tools run, and `tool_result` blocks go back in the next user message. If you keep a manual loop, that handling stays your job, including returning one result per call, matching each by `tool_use_id`, and flagging failures with `is_error: true`.